Windows users whose `git` came from Cygwin or MSYS2 were treated by Claude Code as having uncommitted work from December 16, 2026 onward, as an assumption and without a check. The remedy was to order `PATH` so that Git for Windows came first, which made the check possible. This was a Windows change to auto mode in Claude Code 2.1.349.